For exact details of a Zoom OAuth flow, a scope or an error, the Zoom plugin for Claude keeps a background reference that comes second in the order of work. The preferred starting point is `setup-zoom-oauth`, the workflow for choosing a Zoom app's auth model, scopes and redirect flow. The reference consulted afterward, covering Zoom auth and token lifecycle behavior, is `zoom-oauth`, a skill whose metadata carries the setting `user-invocable: false`.